Hoping for quicker replies, the developer of a wedding-vendor marketplace reduced a long prompt to "Reply to inquiry." The original had explained that Claude writes as a florist, answers engaged couples, and leaves pricing for a later consultation. It had also repeated the tone guidance three times and recounted the company's founding.

Shortening is a valid latency strategy on the Claude API, since fewer tokens to process means a faster response. What should go is unnecessary detail and redundant information: the founding story and two of the three tone reminders.

The intent has to remain clear. Claude lacks context on the developer's use case and might not make the intended inferences when instructions are unclear. Three words don't say who is replying, to whom, or what to leave out. A clear but concise version reads: "Reply warmly as a florist to this couple's inquiry. Save pricing for the consultation."